**Resource link or embedded resource in MCP?**

*Okay, so I keep mixing these up. MCP seems to have two ways to put a resource in a tool result, `resource` and `resource_link`. Are they basically the same thing with different names?*

They differ in whether the contents come along. In the Model Context Protocol 2026-07-28 schema, both may appear in a prompt or a tool call result.

`EmbeddedResource`, with `type: "resource"`, includes the actual contents in its `resource` field, as text or as a base64 blob. `ResourceLink`, with `type: "resource_link"`, has no contents field at all. It identifies a resource the server can read by `uri` and `name`, and can describe it with metadata such as `description`, `mimeType` and `size`.

Embed when the result should contain the data; link when it should only point to it.